Hand-built conversation history deserves a test before traffic moves to Claude Mythos 5.2. Code that constructs `messages` on its own may change earlier turns between requests, which invalidates the thinking blocks it returns. Appending new turns without altering previous ones avoids the problem and brings a second benefit, a warm prompt cache. Point the test for edits to earlier turns at `claude-mythos-5-2`, and resolve each `prefix_binding_mismatch` entry it reports.